Newest first is how the Claude API's beta `GET /v1/organizations/webhooks` call arranges organization webhook endpoints unless told otherwise. To read them in ascending order of their `created_at` timestamp instead, set the optional `order` query parameter to `"asc"`. Its only other value is `"desc"`, the default. Requests need the header `anthropic-beta: webhooks-2026-10-07`, since they return `404` without it.

```bash
curl "https://api.anthropic.com/v1/organizations/webhooks?order=asc" \
    -H 'anthropic-beta: webhooks-2026-10-07' \
    -H "Authorization: Bearer $ANTHROPIC_API_KEY"
```